# Briefing: Operating Self-Hosted Claude Managed Agents

**Status.** Anthropic announced self-hosted Claude Managed Agents on November 12, 2026, as a private beta. An organization that wants access contacts its Anthropic account team. The release lets developers build agents that act directly on company code and internal systems and run those agents in the company's own cloud or on-premise.

**What the organization runs.** All of the service sits in the customer's environment: the harness that calls Claude, the sandboxes that execute the agent's code, the credentials, and the session history. Three components fall to the customer to operate:

- the Managed Agents server
- that server's database
- the workers where agents use their shell and file tools

**Where model requests go.** The destination for requests to Claude is the customer's decision. Requests can be sent to Anthropic directly, to a cloud provider (Amazon Bedrock, Google's Agent Platform, or Microsoft Foundry), or to the customer's own gateway.

**Where session history lives.** The customer's own database holds it. When an organization has zero data retention (ZDR) in place with Anthropic, that arrangement covers the requests sent to Claude just as it covers any other Messages API call.

**What stays the same for developers.** Teams build agents against the same core APIs that the hosted Managed Agents service uses. Who operates the infrastructure changes, while the core interface that developers write against does not.